A technical writer named Priyamvada has several external tool servers connected to Claude Code through MCP. Some days she needs them and some days they are clutter, so she asks how to switch them on or off quickly from inside a session.

Claude Code 2.0.60 enabled two slash commands to quickly toggle all servers. They have this form:

```
/mcp enable [server-name]
/mcp disable [server-name]
```

She types one of them at the prompt to enable or disable her MCP servers.

Her work also involves pulling web pages into the conversation through Fetch. The same release, 2.0.60, updated Fetch to skip summarization for pre-approved websites, so pages from those sites are not summarized.